Hannah works in a very large codebase and expected Claude Code to take in more of it at once and to reason between steps. Since her team switched to an LLM gateway, neither ability seems present, yet no error has appeared and the gateway logs look clean.

She is missing extended context and interleaved thinking. In Claude Code these two capabilities use beta headers only, with no matching request body field. When a gateway strips the header, the upstream never sees the capability request, so there is nothing for it to reject. The features become silently unavailable.

This differs from capabilities that pair a header with a body field, where stripping the header produces a `400`. Hannah should ask the gateway operator to check how `anthropic-beta` is handled. The gateway must forward that header verbatim.